**Composite roles and groups for MCP scopes in Keycloak: good idea?**

*I normally bundle roles and hand them out through groups. Can I do the same for the scopes that our self-hosted Claude Managed Agents use?*

Leave that habit out of this realm. Each of the MCP server's scopes gets a realm role that holds no other role. Keep that role out of the default roles and out of every group, then assign it on the **Scope** tab of the client scope with the matching name.

Check that assignment carefully, because a client scope with no role goes to every agent. Agents receive roles directly: each agent's user has no group, and you assign only the roles of that agent's scopes on its **Role mapping** tab.